**Q: What's switched on out of the box in the agent-sdk-workshop Chief of Staff breakout? I'd like to know my baseline before I experiment.**

The starting config of the Chief of Staff breakout in Anthropic's agent-sdk-workshop enables five components. Three are tools: `schedule`, `knowledge` and `memory`. Two are sub-agents, meaning helper agents that the main agent can delegate to: `summarizer` and `writer`. You change this selection in `config.py`. The workshop suggests three departures from the baseline: adding the `verifier` sub-agent, which is not part of the starting set, removing `memory`, and removing the sub-agents entirely. Rerun the agent after each change.